**Q: Weird one: I ran `ant auth login --profile other-ws` yesterday just to add a second workspace, and today plain `ant` commands hit that workspace instead of my normal one. Bug?**

That's expected behavior. A sign-in that names a profile makes it the active profile, meaning the one the Claude Platform CLI uses when a command doesn't name any. Your sign-in therefore left `other-ws` active. Switch back to your everyday profile (here, `default`) and check the result:

```bash
ant profile activate default
ant auth status
```

The status output shows the active profile, and its `(active)` rows show which credential and workspace are in use.